**Q: If the key behind our Safety Cases poller leaked, the worst outcome is someone seeing our cases, right?**

No, the exposure is wider than that. On Claude Platform, the beta Safety Cases API uses a Console Admin API key, and that key isn't restricted to Safety Cases. Besides listing and reading Safety Cases and Safety Notices through `read:compliance_review_cases`, it can respond to a Safety Case through `write:compliance_review_cases`. It also does everything else that a Console Admin API key does, such as managing workspaces.

You can't narrow it at creation, because there are no scopes to select. Treat the poller's key as a full admin credential: limit who can create and hold these keys, and delete the ones you don't need.